**Q: The platform we run Claude on doesn't have the beta for pinning MCP tool lists. What's the fallback if a server's tools change mid-conversation?**

A: Set `thinking.block_binding.prefix_mismatch_behavior: "drop_block"`, which requires beta `thinking-binding-controls-2026-08-01` and works only where your platform offers that beta.

Here is the background. With the MCP connector (beta), Claude calls tools on a remote MCP server from the Messages API. On Claude Opus 5.6, Claude Sonnet 5.6, Claude Fable 5.2 and Claude Mythos 5.2, a change to the server's tools is treated as a history edit, and the following request can fail with a 400. The pinning beta, `mcp-client-2026-09-15`, is on the Claude API and Claude Models on Google Cloud (Anthropic managed). Elsewhere, `"drop_block"` handles the change by dropping the affected thinking blocks.